**Q: How do I get Anthropic's `ant` CLI onto a Windows PC, and is there anything that trips people up?**

You can install it inside Windows Subsystem for Linux (WSL). Open a WSL shell and use the same curl installer that macOS and Linux use:

```bash
curl -fsSL https://platform.claude.com/install/ant.sh | sh
```

The thing to watch is where your program runs after you authenticate. If you sign in with `ant auth login` from within WSL, run your Claude API code in WSL as well, because that is how the code finds your sign-in. For example, a Python SDK script that depends on the CLI sign-in should be launched from the WSL shell where you logged in.